The web search and code execution pairing on Claude Platform usually follows a short sequence. Claude searches first, then runs code on the results, and it may search once more if that first pass exposed a gap in the data. The follow-up search is optional. The code execution tool runs server-side, which means the developer's application has no client-side sandbox to manage for the Python that Claude writes.